In-app surveys for Claude Enterprise come with default questions that focus on value. One example asks about the most valuable thing someone has done with Claude recently. Another asks what would break or slow down first if the team lost access tomorrow. These defaults are a starting set, since admins can change or remove questions for their organization.